**One session keeps returning to the queue**

An organization Owner, Samir, has clicked **Retry** on the same stuck session four times, and it keeps coming back. He asks the platform team what their logs say. They run a Claude Code self-hosted environment (public beta on Team and Enterprise plans), and the orchestrator's `spawn-runner` hook recorded `requeued` each time in `CLAUDE_RUNNER_SPAWN_REASON` (Claude Code v2.1.318 or later on the orchestrator).

`requeued` means the session was put back in the queue, for example when an Owner selected **Retry** or a blocked session received a new message. It reflects Samir's clicks without explaining the failure. When the same session keeps getting this value, read the error on its `nack session=` lines in the orchestrator log, where the orchestrator reports failed spawn requests to Anthropic. If the hook exited 0, shown by an `ok session=` line, read the runner's log instead.